**Upgraded our Claude apps gateway to 2.1.319 and it now prints warnings at boot. What is it checking?**

Claude Code 2.1.319 (November 6, 2026) added several start-up warnings to the Claude apps gateway. These include warnings for:

- upstreams that mix AWS GovCloud with other upstreams;
- base URL variables in the gateway's environment;
- a case where one policy lists a custom model id by name and another policy's `availableModels` also allows that id;
- policies with no `desktopHome` that rely on `coworkTabEnabled: false` or `chatSessionRetentionDays`, a warning added ahead of Claude Desktop's November 10 change.

Match the warning text against this list to find which upstream, variable or policy to review.